**Decision guide: is the Audible connector the right one to add to Claude?**

The Claude marketplace lists an Audible connector, an add-on that lets a person use Audible from within Claude. The questions below help decide whether it matches a given need, going by what its listing states.

*Are you looking for audiobook suggestions?* That is the connector's stated job. Its listing says to use it for audiobook recommendations and previews from Audible.

*Do you have only a vague idea of what you want?* A vague idea is enough to start. Requests can be framed by genre, mood or topic, and the listing adds that anything else that comes to mind also works as a starting point.

*Do you want to sample before choosing?* Previewing audiobooks is part of what the listing advertises, alongside recommendations.

*How many tools does it expose?* The tool list has one entry, Recommend.

*Do you live outside the United States?* Two cautions from the listing apply. First, results may send you to your local marketplace. Second, audiobook availability is not uniform, since it varies by region.

A person who wants Audible recommendations and previews, and who keeps the regional caveats in mind, can add the connector through the "Add to Claude" link on its marketplace page.